**Resist stretching a prefix across dev, staging and prod**

The same service often runs three times on AWS: once for developers, once for staging and once for live traffic. It can look convenient to loosen one `subject_prefix` with a wildcard so that all three copies authenticate to the Claude API through it. Workload Identity Federation guidance points the other way. Keep the prefix narrow and create a separate federation rule for each environment, with a `match` block that fits only that environment's workload.